Saving a local copy of everything a claude.ai message references means picking the right identifier per entry. For a user's attachment or a file made through tool use, the Claude Compliance API (Claude Enterprise only) expects the entry's `id`. For an artifact, a versioned document, it expects `version_id`. This Python function makes that choice:

```python
def download_key(array_name, entry):
    if array_name == "artifacts":
        return entry["version_id"]
    return entry["id"]  # files, generated_files
```

Send the returned value to the content endpoint that matches the array the entry came from: `files`, `generated_files` or `artifacts`.